**Self-check questions on Message Batches in Go**

These questions cover the Message Batches API, Claude's asynchronous way to process Messages API requests, as the Claude Go SDK presents it.

*1. What is missing from `client.Messages.Batches.Cancel(ctx, batch.ID)`?*

The params struct. The complete call is `client.Messages.Batches.Cancel(ctx, batch.ID, anthropic.MessageBatchCancelParams{})`. An empty `MessageBatchCancelParams` still has to follow the batch ID.

*2. What does this snippet print when the call succeeds?*

```go
b, err := client.Messages.Batches.Cancel(ctx, batch.ID, anthropic.MessageBatchCancelParams{})
if err != nil {
    log.Fatal(err)
}
fmt.Println(b.ProcessingStatus)
```

It prints `canceling`. `Cancel` returns the batch along with an error value, and the batch's `ProcessingStatus` is `"canceling"`.

*3. A function returns `[]anthropic.MessageParam`. Can its result fill the `Messages` field of a request in a beta batch?*

No. Requests in a beta batch use `BetaMessageBatchNewParamsRequestParams`, whose `Messages` are `BetaMessageParam` values. `MessageParam` belongs to non-beta batches.

*4. How does a batch get a `max_tokens` cap of 300,000?*

It opts into the beta `output-300k-2026-03-24`. In Go, that means creating the batch through `client.Beta.Messages.Batches` with `Betas: []anthropic.AnthropicBeta{"output-300k-2026-03-24"}`, and choosing a supported model.

*5. Does that higher cap apply to a batch on Claude Sonnet 5.6? On Claude Opus 5.6?*

It applies to neither. Both models fall outside the set that `output-300k-2026-03-24` supports, so adding the beta is not a way to reach 300,000 output tokens with them.